An Anthropic API request must include four essential fields. The API key identifies the request to Anthropic. The model field holds the name of the model to use, such as "claude-haiku-4-5". The messages field is a list containing the user's input text. Max tokens sets the limit on how many tokens Claude can generate, where tokens are chunks of text such as whole words, parts of words, spaces, or symbols.